Unsigned requests get the same answer as signed ones when a server does nothing but read each `POST` and reply `{"action": "allow"}`. That allow-everything design is enough for a first verdict round trip with Inference hooks, the Claude Enterprise feature where Anthropic calls your server for allow or deny decisions. It performs no check on who sent the request, though. Before you enforce, add signature verification to the server.